Cleaning up credentials closes the repair that moves a Claude Enterprise MCP tunnel onto a certificate authority (CA) added by setup (release 3.0.0 or later for research preview tunnels). Every setup token you got for the install should end up revoked, which an Owner or Primary Owner does under **Setup tokens** for those still active. If the install uses Helm, also remove the stored token by deleting any Secret named `tunnel-setup`.